**Release triage: four tickets for a tutoring app on Claude Sonnet 5**

The app calls the Claude API with thinking (Claude's reasoning before an answer) and prompt caching, which reuses the tools, system prompt and messages from earlier requests. Thinking settings and the effort level belong to the prompt, so each ticket is rated by what it does to the cache between two requests of a conversation.

| Ticket | Change | Tools and system prompt | Messages |
| --- | --- | --- | --- |
| A | Switch the thinking `display` value | Kept | Kept |
| B | Send a setting explicitly at its default value | Kept | Kept |
| C | Change top-level effort for hard exercises | Can miss | Can miss |
| D | Change `thinking.type` for hard exercises | Can miss, depending on the model | Miss |

**A and B: approved.** Neither edit disturbs any cached content.

**C: held.** Claude Sonnet 5 is in the group where a top-level effort change can cost the tools and system prompt cache too. That group also contains Claude Opus 5, Claude Fable 5, Claude Mythos 5 and earlier models. On other Claude models the tools and system prompt would survive, but messages could still miss.

**D: held.** Messages miss outright, and a change to `budget_tokens` behaves the same way.

For cost estimates, C and D are both treated as full invalidations. The planning rule is to assume that the whole cache is lost whenever the thinking type, the budget or the top-level effort changes.

**Replacement for C and D.** Both tickets want more reasoning on selected exercises. Two techniques steer thinking while keeping tools, system prompt and messages cached: adding guidance to the latest user message, and appending per-message effort. The team will try the guidance first, with a sentence asking Claude to check each step of the proof.